**Per-message effort (Claude API beta)**

Per-message effort is a Claude API beta that lets a developer change the effort setting partway through a conversation. The developer adds a system message carrying `output_config.effort` inside the `messages` list. The new effort applies to later turns, and the prompt cache is preserved. As Anthropic announced on September 1, 2026, the feature works on Claude Fable 5.1, Claude Mythos 5.1, and Claude Opus 5 on the Claude API.

The field set on the system message inside `messages`:

```
output_config.effort
```